`readOnlyHint` and `destructiveHint` are MCP tool annotations that hosts surface in their permission UI. The `build-mcpb` security reference in Anthropic's `mcp-server-dev` plugin says a local server should set `readOnlyHint: true` on every read tool and `destructiveHint: true` on tools that delete or overwrite. Hosts can then auto-approve reads and show a confirm dialog for destructive calls. The reference pairs these annotations with its advice to keep read and write operations in separate tools.